Two clients, two storage setups, one review queue: a solar-installation design platform keeps the bucket for a small installer, while a large installer holds its own. The operations lead wants a rule for which items her team handles.

Under Enterprise Frontier Safeguards (EFS), which the platform offers with its Claude-based product, the items are Safety Cases, and the bucket holder is the reviewer. For the small installer, the platform holds the bucket, so the platform's team does the review. The large installer reviews its own Safety Cases, and the platform can't respond to them.

Questions from either installer still go to the platform, which stays its customers' contact for Safety Cases. Pointing them to the Enterprise Frontier Safeguards FAQ won't help, since it doesn't cover a company that gets EFS through a platform.